# Why a returned `continue` or `systemMessage` does nothing on notifications

If a hook script reacts to a Claude Code notification by returning `continue` or `systemMessage` and nothing changes, the cause is the event type. For the `Notification` event, those two fields are thrown away. Suppressing a notification or rewriting its text isn't possible from this hook either. A returned `terminalSequence` does survive, because Claude Code emits it even for Notification hooks.